The only infrastructure person at a small nonprofit already has too many things to patch and keep running. When a colleague asks to link the team's coding assistant to an outside service, she wants to know how much setup is involved and who will keep the connection point up to date.

Anthropic describes remote MCP servers as a lower-maintenance alternative to local servers. An MCP server exposes a service's tools and resources to Claude Code. For a remote server, the user adds the vendor's URL to Claude Code, and no manual setup is required. Updates, scaling and availability are handled by the vendor, so, in Anthropic's account from June 18, 2025, users can focus on building instead of managing server infrastructure.